**Q: Is there a hard size cap on what Claude Code can send in one request?**

Yes. Claude Code calls the Claude API for model responses, and that API limits a request to 32MB. When a request is oversized, Claude Code reports it in one of two ways. The longer message states the cap outright: `Request too large for the API's 32MB request limit`. The shorter one is simply `Request too large`.

Both count as request errors in Claude Code's error categories, so they are not grouped with network or server failures. You can see them in the CLI, the Desktop app or a cloud session, since each of these wraps the same Claude Code CLI.